The `request-id` response header is what to give your Anthropic representative when an oldest-first request to the Claude Compliance API's `GET /v1/compliance/apps/sessions/local/{session_id}/messages` returns `transcript_page_read_limit_exceeded`. That 400 error code means a page of a local session's transcript is too large to read; local sessions run on users' machines. Do not retry the request. Hold on to the pages read so far, mark the session as incomplete, and proceed with the remainder of the export.